A grant-writing service crashes now and then with a JSON parse error. It shows proposals live as Claude writes them into a tool argument, and the crash logs contain strings that end mid-sentence.

The service uses fine-grained tool streaming on the Claude API (`eager_input_streaming` set to `true` on the tool). In this mode the API neither buffers nor validates tool input before sending it, so partial or invalid JSON can reach the client. A response whose stop reason is `max_tokens` can also end halfway through a parameter.

The remedy is to collect the fragments into one string, wrap the parse, and plan for failure. In Python:

```python
import json

def parse_tool_input(fragments):
    try:
        return json.loads("".join(fragments))
    except json.JSONDecodeError:
        return None
```

Input that won't parse can be returned to Claude. After a `max_tokens` stop, the service can retry with a higher `max_tokens` or repair the partial input.